**Q: Repo cleanup day. We're dropping an old vault from our Managed Agents setup with `ant apply --prune`. The secrets stay on the server, right?**

They don't. When `ant apply` (the Anthropic CLI's file-based sync for Claude Managed Agents resources, `ant` 2.18.0 or later) removes a vault through `--prune`, it archives the vault, and archiving purges the secrets stored in it.

Your repo holds no copy to fall back on. A file such as `vaults/team.yaml` describes only the container, with `display_name` and optional metadata, and `ant apply` never reads the credentials inside. Confirm that the secrets are no longer needed before pruning. A coding agent running the command for someone else should never add `--prune` on its own.